Thinking on Claude Fable 5.1 comes in a single mode, adaptive thinking, and it is always on. In this mode the model itself decides how much to think, and the developer steers that depth through the `effort` parameter. On the Claude API, `effort` defaults to `high` for Claude Fable 5.1. The manual `budget_tokens` mode, called extended thinking, belongs to earlier models and is not a thinking mode of Claude Fable 5.1.